**Upgrading an MCP client without losing older servers**

Object-only tool schemas stay valid after the Model Context Protocol (MCP) loosened its tool schema rules, so a client updated for the looser rules can still talk to a server that never changed. The same client also handles updated servers in full. Where neither side has been updated, nothing about the exchange differs from before. These three outcomes are cells of the compatibility matrix in SEP-2106, the Final proposal dated 2026-01-06, which uses "post-SEP" for updated implementations and "pre-SEP" for older ones.